A moving company's quoting assistant answers "move failed" whenever it can't refile a customer's notes, which hides whether the original was missing or the new name was taken. With the memory tool on the Claude API, the application executes Claude's file requests under `/memories`, and Claude reads whatever text comes back. The `rename` command has a separate recommended string for each problem:

- Missing source: `"Error: The path {old_path} does not exist"`
- Occupied destination: `"Error: The destination {new_path} already exists"`

In the second case the existing file stays as it is. The handler reports either failure in a tool result with `is_error` set to `true`:

```json
{
  "type": "tool_result",
  "tool_use_id": "toolu_01C4D5E6F7G8H9I0J1K2L3M4",
  "content": "Error: The destination /memories/booked/lee.txt already exists",
  "is_error": true
}
```

These strings are recommendations, and an application may word them differently.